**Listing the files from one Claude Managed Agents session with the Python SDK: is passing `scope_id` enough?**

You also need a beta header. The Files API is a separate feature in beta, so using `scope_id` for a session requires passing the Managed Agents beta header, `managed-agents-2026-04-01`, through `betas`:

```python
outputs = client.beta.files.list(
    scope_id=session.id,
    betas=["managed-agents-2026-04-01"],
)
for f in outputs.data:
    print(f.filename, f.size_bytes)
```

Here `session` is the object returned by `client.beta.sessions.create`. The results cover what the agent wrote to `/mnt/session/outputs/`. In the Claude Cookbook data analyst example the list also includes the mounted input CSV, so pick out the file you want by `filename`, such as `report.html`.